# Comparing two callback classes in the Zoom Meeting SDK for Windows

In the C++ examples of the zoom-meeting-sdk-windows skill (partner-built Zoom plugin), an application that joins a meeting and captures video writes one callback class for meeting events and another for raw video. They differ in base interface, headers and the data they carry.

| | Meeting event listener | Raw video delegate |
|---|---|---|
| Base interface | `IMeetingServiceEvent` | `IZoomSDKRendererDelegate` |
| SDK headers | `<meeting_service_interface.h>` | `<rawdata/rawdata_renderer_interface.h>`, `<zoom_sdk_raw_data_def.h>` |
| Main callback | `onMeetingStatusChanged` | `onRawDataFrameReceived(YUVRawDataI420* data)` |
| Methods in the example | 9 | 3 |

For the listener, the skill says all 9 pure virtual methods must be implemented. Besides `onMeetingStatusChanged`, they are `onMeetingStatisticsWarningNotification`, `onMeetingParameterNotification`, `onSuspendParticipantsActivities`, `onAICompanionActiveChangeNotice`, `onMeetingTopicChanged`, `onMeetingFullToWatchLiveStream`, `onUserNetworkStatusChanged` and `onAppSignalPanelUpdated`. That last method sits inside `#if defined(WIN32)`, and the example gives all eight of these empty bodies.

The delegate overrides fewer methods. Video frames arrive in `onRawDataFrameReceived`, while `onRawDataStatusChanged(RawDataStatus status)` and `onRendererBeDestroyed()` only print messages in the example.

Headers need attention on the video side. The skill marks `zoom_sdk_raw_data_def.h` as required for the `YUVRawDataI420` type, and the capture code that creates the renderer also includes `<rawdata/zoom_rawdata_api.h>`.

The payloads differ as well. The listener's status callback receives a `MeetingStatus` and an `int`. The delegate receives a frame in YUV420 (I420) format, whose width and height come from `GetStreamWidth()` and `GetStreamHeight()`. Its pixel data is split across `GetYBuffer()` for brightness, `GetUBuffer()` for blue-difference and `GetVBuffer()` for red-difference.